Anthropic's webinar with British Columbia Investment Management Corporation (BCI) on Claude's Financial Analysis Solution covered financial MCP integrations under the topic "MCP ecosystem power." According to Anthropic, these integrations create seamless research workflows. A further topic, "Implementation best practices," presented what Anthropic calls proven strategies for deploying advanced financial analysis solutions at scale.